# Decision guide: upload to a Claude chat or to a Claude project?

Claude lets you upload a file to an individual chat or to the Files section of a project. The two destinations have different purposes and different limits.

| | Chat upload | Project file |
|---|---|---|
| Size per file | 500MB | 30MB |
| Number of files | Up to 20 per chat | Unlimited, but total content must fit within Claude's context window |

Chat uploads have two more limits: images can measure up to 8000x8000 pixels, and PDFs can have up to 1000 pages. The context window in the table is the amount of content that Claude can work with at one time.

**Will you need the file in several conversations?** Choose the project. Its Files section keeps material as a persistent reference across conversations.

**Is the file larger than 30MB?** It exceeds the project limit. A chat accepts a file of up to 500MB.

**Do you have more than 20 files?** One chat can't hold them all. A project sets no cap on the count, provided that the combined content fits the context window.

**Does the visual content matter?** Project files are handled by text extraction only, which means that Claude pulls out the text. Multimodal PDFs, whose visual elements are processed along with the text, are the exception.

Meeting the size and count limits may not be enough in either place. Additional token limits may apply, based on the length of the extracted content. Tokens are the units in which the length of text is measured.